Who spoke, when, and what was said are recorded for every entry in a remote (cloud) session transcript that the Compliance API returns to a Claude Enterprise organization:

```json
{
  "id": "csev_01BcDeFgHjKmNpQrStUvWxY4",
  "role": "assistant",
  "created_at": "2026-07-01T17:04:06Z",
  "content": [
    {
      "type": "text",
      "text": "I'll start by reading the spreadsheet...",
      "truncated": false
    }
  ],
  "sent_by_user_id": null,
  "content_unavailable": false
}
```

The other role is `user`, and the `content` array can also contain `tool_use` and `tool_result` blocks. If the content cannot be returned at all, as when it is past the size bounds, the message reports this by setting `content_unavailable` to `true`.